First used Claude on Bedrock in September 2026? That account falls on or after the August 31, 2026 cutoff, so edited history ahead of replayed thinking blocks draws a 400. An account that began in July 2026 might or might not receive it. Vertex projects follow the same date. The cutoff concerns models other than Claude Opus 5.6, Claude Sonnet 5.6, Claude Fable 5.2, Claude Mythos 5.2 and Claude Mythos 5.1, and it governs the preserved-thinking 400 when `prefix_mismatch_behavior` is unset.